**Before I add the Page2AI plugin from the Claude marketplace, I want to check my understanding: the web pages aren't fetched by software running on my own machine, are they?**

Your understanding is correct. According to the Page2AI listing, pages are fetched by the hosted Page2AI server at page2ai.igorsaevets.com, and as a result nothing is installed on your computer. When you ask Page2AI to convert a public web page URL into Markdown for LLM context, the retrieval of that page happens on the hosted server at that address instead of through a locally installed tool.